Setting up a pipeline that edits the plugins Claude loads in Slack takes two items beyond the Claude Tag API prerequisites. One is the ID of the Claude Tag Bundle that loads the plugins, which begins with `capp_`. The other is an Enterprise Admin API key stored in `ANTHROPIC_API_KEY`. Changing the plugin list calls for `write:claude_tag`, viewing it calls for `read:claude_tag`, and discovering your organization's plugin IDs calls for `read:plugins`. The API is in beta and serves only Claude Enterprise organizations.